A DevOps engineer has allowed the entire Bash tool in Claude Code so that shell commands run without asking. After upgrading, he gets a permission prompt anyway when a command tries to write to a credentials file, and he suspects that his rule is broken.

The rule is intact, and the prompt is deliberate. Claude Code's file tools refuse outright to write to certain files: the Anthropic profile store and the host credentials file. Claude Code 2.1.287 changed how shell writes to those files are handled. Whole-tool `Bash` allow rules, meaning rules that permit the tool as a whole, now prompt for such writes instead of running them. Allowing hooks, which approve a tool call, were changed in the same way. He sees the prompt and decides whether the write goes ahead.